`token_file`, `kubernetes` and `approle` are the login methods for HashiCorp Vault on a self-hosted Claude Managed Agents server, and they apply only with `secret_store.type: hashicorp_vault`. Configure exactly one. `secret_store.token_file` is the path of a file holding a Vault token, which another process, such as Vault Agent, keeps current. The `kubernetes` method requires `secret_store.kubernetes.role`, the Vault role that the server logs in as. The `approle` method requires two settings: `secret_store.approle.role_id` for the role's ID, and `secret_store.approle.secret_id_file` for the path of a file with the role's `secret_id`.